**Self-check: four questions on `thinking_turns`**

These questions concern `clear_thinking_20251015`, the Claude API's beta context editing strategy (header `context-management-2025-06-27`) for clearing thinking blocks from earlier assistant turns. Its option `keep: {type: "thinking_turns", value: N}` sets how many recent assistant turns retain their thinking.

**1. A request lists the strategy with no `keep` and targets Claude Sonnet 4.6, which by default keeps all prior thinking. What applies?**
`{type: "thinking_turns", value: 1}`. That value holds on every model once the strategy is present without `keep`. Claude Sonnet 4.6's own default would apply only if the strategy were absent.

**2. Claude calls a tool, and the application replies with a user message made up solely of `tool_result` blocks. Has a new turn begun?**
No. That message continues the turn in progress, so even a value of 1 leaves this turn's thinking in place.

**3. Turn A had thinking, turn B had none, and the user has just asked a new question. With N set to 2, does turn A's thinking survive?**
No. The count includes the turn in progress and turns that contain no thinking. The new turn and turn B use up both places.

**4. The request ends with the user typing "Now summarize that." N is 1. How much earlier thinking remains?**
None. Any user message other than a pure `tool_result` message opens a new turn, and that turn takes the single place. Thinking is cleared from every earlier assistant turn.